# Troubleshooting: One Model Looks Far Worse Than Another in an Eval

**Symptom.** An eval hill-climb on a Claude-powered app (a loop of running a fixed eval, changing the app and re-running) compared two models. One shows many more zero scores, and the draft report is about to call it less capable.

**First check: what caused the zeros?** A single failure rate hides mixed causes. Build a failure taxonomy that counts four classes separately:

- refusals
- harness or serving errors, the harness being the code that runs the app against the eval cases
- timeouts
- genuine capability misses

**Second check: classify per model.** Do this before quoting any gap. Look for a failure mode that only one of the models triggers. A typical case is a tool-calling convention that the harness rejects from that model alone. Such a failure is a harness bug that confounds the comparison, and it does not show a capability difference.

**Fix in the report.** Quote the gap twice: once with the affected attempts included and once with them removed.

**Related symptom.** The winning prompt was tuned on one model, and it is due to serve others too. Failures depend on the model, so the measured win does not carry over by default. Run the winning version once on each additional model before recommending it, and publish numbers per model.

**If doubt about the winning version remains.** Add two or three before/after transcript pairs. Each pair puts one prompt's baseline run beside its run under the winning version. Choose cases that display the behavior the changes aimed at, so a reader can see the quality shift directly without relying on the score alone.